# The Delete a Vault endpoint in the Claude API

A vault in the Claude API is identified by a unique ID that begins with the prefix `vlt_`, such as `vlt_011CZkZDLs7fYzm1hXNPeRjv`. The Delete a Vault endpoint removes one vault, and it is part of the beta API. A client calls it with the HTTP method `DELETE` on this path:

```
DELETE /v1/vaults/{vault_id}
```

The placeholder in braces is the endpoint's only path parameter. `vault_id` is a string holding the unique identifier of the vault to delete, so the URL itself determines which vault the request targets.

Three request headers are listed for the endpoint, and each is marked optional:

- `anthropic-version` takes a string.
- `anthropic-beta` takes an array of `AnthropicBeta` values.
- `anthropic-workspace-id` takes a string.

Although `anthropic-beta` is marked optional, every curl example that Anthropic gives for this beta endpoint sends it as `anthropic-beta: managed-agents-2026-04-01`.

The response is a `BetaManagedAgentsDeletedVault` object, which serves as confirmation that the vault was deleted. It has three fields. `type` always holds the literal value `"vault_deleted"`. `vault_id` repeats the unique `vlt_...` ID of the vault that was removed. The third field, `id`, is deprecated in favor of `vault_id`.

The name `vault_id` therefore appears on both sides of the exchange: in the request it is the path parameter that selects a vault, and in the response it is the field that reports which vault was deleted.